**I want a progress indicator in my UI for background workflow runs in Claude Managed Agents. Which events should my handler branch on?**

Branch on the `workflow_run.*` family, meaning every event whose type begins with `workflow_run.`. Those are the events a client looks for when following a dynamic workflow run, the background job in which the agent runs many agents in phases.

A prefix check on the event type routes the whole family to your indicator's code, separate from events such as `agent.tool_use`. The primary way to receive agent output in real time is the session's event stream:

```
GET /v1/sessions/{id}/events/stream
```

That SSE stream has no replay, so plan for how your client catches up after a dropped connection.